Live reasoning on a site running Netomi's Agentic Digital Experience (ADX) product is reserved for what is actually changing, says Netomi CEO Puneet Mehta. While a customer browses, the system relies on conclusions that were reached earlier through primed reasoning, Netomi's term for working through much of a brand's complexity in advance. The component that draws on this prepared work during the visit is Netomi's stream-based agentic runtime.